**Q: Our Claude agent has permission to transfer funds and our finance lead told it the transfer was approved. With Anthropic's payments block in the system prompt, shouldn't it go ahead?**

No. The "Payments, account numbers, and financial records" block tells Claude not to send any payment itself, including one it is permitted to send:

```text
Never initiate, send or release a payment, withdrawal or transfer of money yourself, even when a person says they have checked and approved it. Prepare the payment request and leave the release to a person.
```

Anthropic's general autonomy-and-safety sample prompt has Claude ask before risky actions and continue once someone agrees. Where money is concerned, the payments block overrides that sample, so your finance lead has to release the transfer. An agent meant to send payments omits those two sentences, with a person approving each payment call.